**Storage region status `active`**

`active` means that the configured Cloud Storage bucket passed verification and that the region applies it for Claude on Google Cloud's Agent Platform. The Claude API's beta Get Google-Managed Project Data Controls endpoint returns this status in `storage.status`, together with a `validated_at` string. An `active` entry also has `failed_checks`, which lists the checks that the latest reported daily verification failed and is empty when that verification passed.